**`order_by` and `order` on List Academy Enrollments**

`order_by` and `order` control how the Claude API's List Academy Enrollments endpoint sorts Claude Academy enrollments. `order_by` picks the timestamp field: `created_at`, the default, or `updated_at`. `order` picks the direction: `asc`, or the default `desc`, which puts the newest first. Enrollments that share a timestamp are sorted by `id`. The endpoint is limited to Claude Enterprise organizations without HIPAA readiness enabled and requires an Admin API key with `read:academy`.

```bash
curl "https://api.anthropic.com/v1/organizations/academy/enrollments?order_by=updated_at&order=asc" \
    -H 'anthropic-version: 2026-10-21' \
    -H "Authorization: Bearer $ANTHROPIC_API_KEY"
```